A paragraph in a hotel chain's staff guide reads "Allow up to two per room," and only the title above it says that the subject is pets. Amara, who is building a Claude assistant for front desk staff, noticed that her indexing script throws those titles away. The Claude Cookbook guide to retrieval augmented generation (published July 2, 2024) keeps them. In its Python `VectorDB` class, `load_data` joins each chunk (a piece of a document) with its heading before creating the embedding, the vector used for search:

```python
texts = [f"Heading: {item['chunk_heading']}\n\n Chunk Text:{item['text']}" for item in data]
self._embed_and_store(texts, data)
```

The combined string is what Voyage AI's `voyage-2` model embeds. The original chunk records are stored unchanged as `self.metadata` alongside the embeddings. To follow the pattern, Amara gives every record a `chunk_heading` field and a `text` field.